A head of data science is deciding whether to try a newly released model on launch day and asks how a peer at another company handled it. Jordan Christensen, SVP of Data and AI Engineering at the healthcare company League, started immediately with Claude Fable 5. In Anthropic's Claude Enterprise case study he said: "I went into Fable the day it came out and started using it, and I was unlocked even further." He added: "Anthropic keeps delivering and keeps opening up these new things. It was really changing the way that I was working." The case study presents his experience as support for League's earlier decision to commit to Claude without a formal head-to-head evaluation of tools.